Superhuman Docs is a plugin listed in the Claude marketplace at claude.com/marketplace/plugins/superhuman-docs. Its tagline reads "Create, search, update docs and tables". The plugin connects Claude with Superhuman Docs, and its stated aim is to bring a user's docs, tables and data into that user's AI workflow.